**The Asana setup for Claude Code has me registering a localhost redirect. That looks like a leftover dev value to me. Shouldn't it be a public address?**

It should stay as `localhost`, which is the correct value. Claude Code is a local client: it runs on your computer and catches the OAuth callback on your own machine. The OAuth app that you create in Asana for its V2 MCP server therefore points back to that machine.

The exact Redirect URL to register under OAuth in the Asana developer console is:

```
http://localhost:8080/callback
```

The Asana plugin's README describes this address as `localhost` by design, explaining that Claude Code catches the authorization code on a local listener.